Writing a rebuttal, evaluating a competing explanation, or seeking evidence against one's own claim counts as scientific argumentation. Asking students in grades 6–12 how a phenomenon connects to a real-world problem or decision supplies a societal/ethical dimension. Introducing a conceptual element, beyond vocabulary alone, of the next NGSS Performance Expectation (PE) in the disciplinary core idea (DCI) progression is a forward PE preview. Each qualifies as a real above-level extension under rule R7 of the science reference for the `k12-lesson-differentiation` skill in anthropics/k12-teacher-skills.